Six hundred new ranges won't fit in a single update to a Claude organization's IP allowlist through the Admin API (beta). Start by reading the list, send it back with 450 of the additions, and build the next request from that response to add the other 150. Where ranges replace older ones, the additions go first. Both saved lists are live, so both must contain the address you send from. Attempting more than 450 additions and removals at once returns 400 `ip_allowlist_too_many_changes`.